# How to log shell commands and MCP tool calls in Claude Code

Claude Code hooks are shell commands that run on lifecycle events and receive the event's data as JSON on stdin. On `PreToolUse`, `PostToolUse`, `PostToolUseFailure`, `PermissionRequest` and `PermissionDenied`, the `matcher` field filters by tool name (`Bash`, `Edit|Write`, `mcp__.*`), which lets you log chosen tools only. `PreSkillShellCommand` similarly filters by the tool that runs the command, with values `Bash` and `PowerShell`.

**1. Log successful Bash commands.** `PostToolUse` fires after a command succeeds, so `tool_input.command` holds what ran. `jq -r` extracts that string and `>>` appends it to a file.

**2. Work out the MCP tool names.** MCP tools follow the pattern `mcp__<server>__<tool>`, as in `mcp__github__search_repositories` and `mcp__filesystem__read_file`. A server bundled in a plugin gets a scoped server segment instead, as in `mcp__plugin_my-plugin_db__query`. The regex `mcp__github__.*` covers every tool from the `github` server, while `mcp__.*__write.*` matches across servers.

**3. Log GitHub tool calls to stderr.** Sending the message to stderr puts it in the debug log and leaves stdout clean for JSON output.

**4. Put both hooks in a settings file** such as `~/.claude/settings.json`:

```json
{
  "hooks": {
    "PostToolUse": [
      {
        "matcher": "Bash",
        "hooks": [
          {
            "type": "command",
            "command": "jq -r '.tool_input.command' >> ~/.claude/command-log.txt"
          }
        ]
      }
    ],
    "PreToolUse": [
      {
        "matcher": "mcp__github__.*",
        "hooks": [
          {
            "type": "command",
            "command": "echo \"GitHub tool called: $(jq -r '.tool_name')\" >&2"
          }
        ]
      }
    ]
  }
}
```

**5. Verify.** Type `/hooks` at the Claude Code prompt and check that both hooks are listed under their events.